# Decision guide: event stream or webhook in Claude Managed Agents?

Claude Managed Agents offers two ways to hear about a session. The SSE event stream carries most real-time interaction. Webhooks report major state changes without polling, which suits sessions that run for a long time. The two complement each other.

**You need to answer async tool calls.** Choose the event stream. With async tools, a call can be waiting on you while the session still reports `running`, and the `session.status_idled` webhook might not be sent for it. Respond to each call as it appears on the stream.

**You want to know when an outcome evaluation finishes.** Choose the webhook `session.outcome_evaluation_ended`. It marks the completion of evaluation for one iteration.

**You display a session's name or configuration elsewhere.** Subscribe to `session.updated`, which fires when session properties like these change.

**You track the agent definitions in a workspace.** Use the webhooks `agent.created`, `agent.updated`, `agent.archived` and `agent.deleted`. They describe the lifecycle of agent resources and are a different thing from the agent events that a session's stream delivers. Note the narrow trigger for `agent.updated`: a new version of the agent must have been published. An update that produces no new version sends nothing.

## Availability conditions

- **Status:** beta, with the header `managed-agents-2026-04-01`.
- **Platforms:** the Claude API and Claude Platform on AWS, in beta on both.
- **ZDR:** not eligible, apart from self-hosted Managed Agents under Legacy ZDR.
- **Retention:** sessions hold state, and their transcripts remain until you delete them.